A user might ask to update an international expansion for a country that has no tracker file yet. The way forward in that situation is to start a tracker with the kickoff command:

```
/employment-legal:expansion-kickoff [country]
```

Claude is told to say that it found no tracker for that country and to direct the user to this command. The instruction comes from the `expansion-update` skill in the employment-legal plugin, published in Anthropic's claude-for-legal GitHub repository.